A communications lead at a regional bank notices that the AI agents his team tried produce generic output, and he wonders what they are missing. Slack Chief Product Officer Jaime DeLanghe offers an answer in her essay "The Work is the Conversation," which Anthropic describes in its article on how Slack builds human-agent teams. She argues that the conversation around the work is the context agents need in order to be useful. With that context, she says, agents can finally help achieve a decades-old goal: turning scattered knowledge into productivity. The essay extends to agents the case she has long made for people, that conversations, decisions and work in progress belong in channels anyone at the company can read and search. Following her argument, the communications lead would put the team's discussion where the agents can see it.